**Claude Support team: refunds for an account you can't access**

The Claude Support team handles refund requests from people who can't log in to the Claude account associated with a payment, for example because they can no longer access the email account used to sign up. Contact the team from another email address, and cc the address that is tied to the inaccessible account. Then write back to cancel the paid plan and request the refund, so that the team can assist.